**My spend-cap check works for the Claude Messages API but never fires for Claude Managed Agents. Should I regex the message instead?**

No. Your check misses because only the Messages API adds the error code `enforced_spend_limit_reached` to the 429 `rate_limit_error` that signals the monthly spend cap. Other APIs that return this 429, Claude Managed Agents among them, leave the code out. There, the `message` text is the only thing separating a spend cap from an ordinary rate limit, and you shouldn't match it in code.

Cap your retries after any 429 instead. A spend-cap 429 keeps failing until access resumes, so an unbounded retry loop would spin for that whole time. With a limit, your code gives up whichever cause is behind the error.